**Hiding third-party plugin and skill names from Agent SDK telemetry**

Claude Agent SDK telemetry includes attributes called `plugin.name` and `skill.name`. Keeping the opt-in content variables unset stops the agent's read and written content from being exported over OpenTelemetry, but concealing the names of third-party plugins and skills in those two attributes takes an explicit value. To hide them as well, give the tool details environment variable a value of zero: `OTEL_LOG_TOOL_DETAILS=0`.